Support staff at a language-learning app keep asking their Go developer why a Claude request failed, and a broad label in the log rarely answers them. She wants to know whether typed definitions exist for narrower causes before she invents her own.

They do: the `shared` package of the Anthropic Go SDK (anthropic-sdk-go) defines `shared.ErrorDetailsUnion` along with many specific response types whose names end in `ErrorDetails`. Examples include `ClaudeCodeVersionTooOldErrorDetails`, `CMEKKeyDisabledErrorDetails`, `EnforcedSpendLimitReachedErrorDetails`, `InferenceGeoRequiredErrorDetails`, `OrganizationOnHoldErrorDetails`, `RampLimitExceededErrorDetails`, `RequestBodyTooLargeAfterDecodingErrorDetails`, `SandboxEgressRestrictedErrorDetails` and `SkillNameTakenErrorDetails`. Searching the package for the `ErrorDetails` suffix shows the rest. These types are distinct from the ones ending in `ErrorObject`, such as `shared.RateLimitErrorObject`, and she refers to them with the `shared.` prefix.

```go
var details shared.ErrorDetailsUnion
var nameTaken shared.SkillNameTakenErrorDetails
```